**Checklist before switching production to a cheaper Claude configuration**

Use these checks after an eval-driven cost search has picked a model tier and effort setting. Each is illustrated with a measured migration on a frontier-hard eval.

- [ ] **The winner was rerun fresh.** The score that selected a configuration is one draw. The measured winner earned 11 of 20 at selection; three new runs in its confirm, the closing test registered in advance, returned 11, 6 and 11.

- [ ] **The stability clause was evaluated and its result recorded.** A confirm can fail after a winner is chosen. The 11, 6, 11 spread failed the clause, which made that winner a cautionary case despite its lower cost.

- [ ] **Savings are means over those fresh runs.** Against the same model at its high effort setting, the measured winner cost 46% less on fresh-run means. The cheapest single selection pass had indicated 50%, which is the favorable end of the spread and not the reportable figure.

- [ ] **The pricing basis is written down.** Check how the eval harness's ledger prices cache reads and writes before quoting absolute costs. The measured -46%, and the -43% against the old-model baseline, both came from the harness's own token ledger. Under API billing for cached tokens, using exact token counts from the cache breakpoints, the reductions were a few points smaller, near -40% on the baseline comparison.

- [ ] **Both arms use the same accounting.** In the measured case both were costed from the ledger and both were then re-priced, so the comparison was like-for-like either way. Ratios between configurations on one basis hold up better than absolute costs.